**Reply to a product manager: "What did the agent actually do yesterday?" (Claude Managed Agents)**

Hi Priya,

You can answer this in the Console session viewer without anyone writing code. Only Developers and Admins can open it, so check your role first.

In the Console sidebar, choose Managed Agents and then Sessions. The list shows each session's ID, name, status, agent, tokens in/out and cost. If you have the session ID, search for it. If you don't, narrow the list with the status and created filters.

Inside the session, the transcript is grouped by model request. You will find thinking, tool calls with their inputs and results, and streaming text there.

You mentioned a step involving the word "invoice". Type it into the Filter events box above the transcript and press Enter to move from one match to the next. The box matches on ID, type and tool name as well as text.

For the report that the agent was meant to write, press `d` to toggle the Inspector side panel and open the Resources tab. Files in `/mnt/session/outputs` are listed there, along with mounted files, repos, skills under `/workspace/skills`, and memory stores with the memory changes made in this session.

If something looks wrong, send me two things. The first is a link to the event, which you make by adding `?event={event_id}` to the session URL. The second is the transcript, through copy or download-as-JSON. An active filter also filters the export, so clear "invoice" from the box before downloading if you want me to see the whole run.

Thanks,
Tomás